**Q: Belvo's Claude connector links bank accounts in both Brazil and Mexico, right?**

Not according to its listing. The Belvo MCP connector in the Claude marketplace covers two countries, with different sources named for each. In Brazil, it is available for bank accounts and INSS records. In Mexico, it is available for SAT records and IMSS records. Bank accounts are named only for Brazil, so a user in Mexico would link SAT or IMSS records as the data that Claude uses when answering money questions. A user in Brazil can choose between bank accounts and INSS records when deciding what to connect.